`us-docker.pkg.dev/anthropic-public-registry` hosts the three artifacts that make up a Claude Enterprise MCP tunnel release:

```text
charts/tunnel           Helm chart
images/tunnel-gateway   proxy image
images/tunnel-client    client image
```

All three are signed by Anthropic's release workflow. The signatures are not examined by Docker, Helm or Argo CD, which leaves the check to the operator, ahead of every install and every upgrade.